# Code review: a streaming relay in the Anthropic TypeScript SDK

The change under review forwards every stream event to a logger.

```ts
const stream = client.messages.stream({
  model: 'claude-sonnet-5-6',
  max_tokens: 1024,
  messages: [{ role: 'user', content: 'Summarize the plan.' }],
});

stream.on('streamEvent', (event) => console.log(event));
await stream.finalMessage();
```

**Comment 1: the handler can miss events.** On a `MessageStream`, `streamEvent` isn't fired for anything that arrives before `message_start`, because the accumulated message snapshot doesn't exist yet. A relay that wants everything should iterate, since `for await` and `.toReadableStream()` yield those events.

**Comment 2: `finalMessage()` is used only to wait.** It resolves with the last message received from the API and throws if there is none. The method meant for waiting is `await stream.done()`, an empty promise that resolves when the stream is done. For just the last message's text there is `await stream.finalText()`.

**Comment 3: the accumulated message is never read.** `client.messages.create({ stream: true, … })` suits this job. It returns an async iterable of chunks and uses less memory, chiefly because it builds no message object for you.

**Comment 4: plan for a failure midway.** If the stream fails, the `for await` loop still delivers the events that came before the failure, and the error is thrown after them.

Suggested revision:

```ts
const chunks = await client.messages.create({
  model: 'claude-sonnet-5-6',
  max_tokens: 1024,
  messages: [{ role: 'user', content: 'Summarize the plan.' }],
  stream: true,
});

try {
  for await (const chunk of chunks) {
    console.log(chunk);
  }
} catch (error) {
  console.log('stream failed after partial output', error);
}
```